Line counts mark a read, and a single flag marks a write, in file results from the code execution tool on the Claude API. This result holds a file's type, text, and line numbers:

```json
{
  "type": "text_editor_code_execution_view_result",
  "file_type": "text",
  "content": "{\n  \"setting\": \"value\",\n  \"debug\": true\n}",
  "num_lines": 4,
  "start_line": 1,
  "total_lines": 4
}
```

It comes from the `view` command, called with a `path`. A result with `is_file_update`, telling whether the file already existed, comes from `create`, called with `path` and `file_text`. Both commands belong to `text_editor_code_execution`.